**Seeing which commands run in Claude Code**

A report of command usage built on Claude Code's OpenTelemetry events shows `compact`, `debug`, and other built-in or bundled commands by name. Aliases like `reset` show up in their typed form, without conversion to the canonical name. Custom, plugin, and MCP commands appear only as `custom` or `mcp` until detailed logging is on:

```bash
export OTEL_LOG_TOOL_DETAILS=1
claude
```

These values come from the `command_name` attribute, which the `claude_code.user_prompt` event sets whenever a prompt invokes a command.